**Worked example: four calls to a tool that uses `x-mcp-header`**

SEP-2243 is a Model Context Protocol (MCP) proposal for the Streamable HTTP transport, created 2026-02-04. It is Final and historical, and the current specification is authoritative. Under it, a tool property marked `x-mcp-header` is mirrored into an `Mcp-Param-{Name}` header, and these custom headers are validated by the same rules as the standard ones.

The tool `generate_report` declares this optional property in its `inputSchema`:

```json
"priority": {
  "type": "string",
  "description": "Request priority: low, normal, or high",
  "x-mcp-header": "Priority"
}
```

**Call 1: a value is supplied.** The arguments include `"priority": "high"`, so the client MUST send the header:

```http
Mcp-Method: tools/call
Mcp-Name: generate_report
Mcp-Param-Priority: high
```

A server that processes the body, and does not merely forward it, MUST confirm that the header equals the body value. Had the header been Base64-encoded, the comparison would use the decoded text.

**Call 2: `priority` is `null` or left out.** In both variants the client MUST omit `Mcp-Param-Priority`, and the server MUST NOT expect to see it.

**Call 3: the body says `high` but no header arrives.** This client is non-conforming. The server MUST refuse the request with HTTP `400 Bad Request` and JSON-RPC error code `-32001` (`HeaderMismatch`).

**Call 4: the header contains a raw non-ASCII character.** Header values are limited to visible ASCII, space and horizontal tab, and the client should have used the `=?base64?{Base64EncodedValue}?=` form. The server MUST reject `Mcp-Param-{Name}` headers holding invalid characters, and an invalid custom header earns the same `400` and `-32001` as a missing one.